**Q: People keep saying "stop ZDR" for an end customer. What do I actually do as the platform?**

Take that customer's requests for the models covered by your zero data retention (ZDR) terms and move them to 30-day retention. That move is what stopping ZDR consists of on Claude Platform.

You do it when the customer's `programs.efs.status` is `rejected`, when it turns `pending` after being `active`, when it's `active` but the `data_retention_exemption` feature sits at `inactive` for more than a few minutes, or when Anthropic instructs you to. Removing the customer's eligibility mark, which ZDR shares with Enterprise Frontier Safeguards (EFS), is a separate action. Among those status results, only `rejected` calls for it.